A regulatory associate at a small device startup got partway through drafting a study protocol on Monday, closed her laptop, and now wonders whether she has to begin again from scratch. She was using the clinical-trial-protocol-skill from Anthropic's anthropics/life-sciences repository, which saves its progress in waypoint files, the JSON and markdown files in its `waypoints/` directory.

She doesn't have to start over. When she restarts the skill and chooses Full Protocol, its first instruction to Claude is to check whether this file exists:

```
waypoints/intervention_metadata.json
```

If the file is there, the skill loads the metadata, reads the `completed_steps` array, and resumes from the next incomplete step. If the file is absent, the workflow begins at Step 0, which collects information about the device or drug.